# Comparison: The Quality Checks and the Completion Summary in Step 2

Step 2 (Protocol Foundation) of the clinical-trial-protocol skill in the anthropics/healthcare repository drafts the title page and Sections 1-6 of a clinical trial protocol. Two closing tasks are easy to confuse: verifying the draft and reporting on it.

| | Quality checks | Completion summary |
|---|---|---|
| Action | Claude verifies them before finalizing | Claude displays it |
| Form | A checklist | A concise status report |
| Subject | The content of the draft | What was created and what comes next |

**What the summary reports.** It shows the intervention name, the protocol version and date, Step 2's completion status, the foundation file with its size, and a DRAFT disclaimer. The next steps it names are reviewing the foundation and continuing to Step 3 for intervention details (Sections 7-8). The skill's example output lists the title page and then the finished sections: Statement of Compliance (1), Protocol Summary (2), Introduction (3), Objectives and Endpoints (4), Study Design (5) and Study Population (6). In that example, Section 2 covers the Synopsis, Schema and Schedule of Activities, Section 3 covers Rationale, Background and Risk/Benefit, and Section 6 covers inclusion and exclusion criteria.

**What the checks verify.** They look inside those sections. The Schedule of Activities table needs 20-30 rows and 12-20 columns. There should be 10-15 detailed inclusion criteria with specific values and 15-30 detailed exclusion criteria that cover all categories. The synopsis table has to agree with the objectives/endpoints table. Both the study design rationale and the background must draw on the skill's Phase 1 research findings, and device or drug terminology must be used correctly.